The Anthropic Software Directory Policy governs how Model Context Protocol (MCP) servers listed for Claude respond to tool calls. Servers must handle errors gracefully and provide helpful feedback rather than generic error messages. They must also be frugal with tokens: the amount a given tool call uses should be roughly commensurate with the complexity or impact of the task. When possible, users should be given options to exclude unnecessary text from the response.